The finance lead at a nonprofit keeps a close watch on software spending. Staff can find the organization's Claude plan when they sign up with a work email, but he wants a person to look at every request before it costs anything.

For Claude Team and Enterprise organizations, "Require admin approval" fits. It is one of two choices for New member approval, found under User provisioning in Organization settings > Organization and access. In this mode an admin reviews join requests one at a time, and nobody is added to the organization until the admin approves.

Billing follows the approval: it begins when the request is approved, not when it is sent. If no seat is free at the point of approval, a new seat is purchased, so approving a request can add to the nonprofit's bill.